**Zoom Smart Embed feature flags: can I manage them independently of the version?**

No. The Zoom plugin's Smart Embed CRM integration scenario for Zoom Contact Center says to keep feature flags aligned with the Smart Embed version path. Smart Embed is the iframe used to embed the Contact Center softphone in a CRM with screen-pop and contact lookup, and the scenario appears in the plugin's contact-center skill in Anthropic's knowledge-work-plugins repository. Flag alignment is the fourth and final item in its flow, following loading the iframe, handling postMessage events such as `zcc-init-config-request`, and returning contact search results and routing the screen-pop in the CRM.